A developer of a newsroom fact-checking agent plans to rewrite a timestamp in the system prompt on every turn and strip old timestamps from the history. Both edits would alter text that was already sent, and the developer wants repeated context to keep being read from the cache.

The elapsed-time clock that Anthropic measured on the Claude API with Claude Opus 5.5 avoids such edits. Prompt caching reuses a prefix, the opening part of a prompt, when it matches on a later request. So each new clock, such as `[elapsed 252s]`, is added to the end of the newest `user` message, and earlier clocks are left where they were. The system prompt stays the same throughout. The cached prefix therefore still matches on the next request.

If the fact-checker grows into a lead agent with helpers, all of them read the same clock.